**Code Review: Caching Tools and the System Prompt for Claude on Amazon Bedrock**

The submitted Python code builds these two lists for every request to Claude. The schema variables contain the specifications of two date and time tools.

```python
tools = [
  {"toolSpec": add_duration_to_datetime_schema},
  {"toolSpec": get_current_datetime_schema}
]

system = [
  {"text": "You are a senior software..."}
]
```

**Comment 1: add cache points here.** Prompt caching lets Claude reuse work from an earlier request, and a cache point marks where the cached content ends. Cache points are not limited to user messages. Tool definitions and system prompts accept them too, and these two places are the most common and most valuable ones, because their content rarely changes from one request to the next.

**Comment 2: suggested change.** Append the `cachePoint` entry after the last tool spec, and after the system text:

```python
tools = [
  {"toolSpec": add_duration_to_datetime_schema},
  {"toolSpec": get_current_datetime_schema},
  {"cachePoint": {"type": "default"}}
]

system = [
  {"text": "You are a senior software..."},
  {"cachePoint": {"type": "default"}}
]
```

**Comment 3: keep the cached content stable.** Claude uses the cache only when the content before the cache point is completely identical to what it saw earlier. A change as small as adding "Please" to the start of a prompt prevents the cache from being used, and Claude then processes everything from scratch. Do not reword the system text or edit the tool specs between requests that are supposed to share cached work.

**Comment 4: confirm the size.** The Claude with Amazon Bedrock course requires at least 1024 tokens before a cache point, so verify that the real content reaches that length.